"Will the model still exist when our exhibition closes?" A museum asks this of the freelancer who built its audio-guide script generator on Claude Opus 4.7. The exhibition runs until February 2027, and nobody wants to retest the tool halfway through.

The model's lifecycle status answers the question. Claude Opus 4.7 is listed as Active (legacy), meaning that it is still available although Claude Opus 5.6 is the current Opus model. Its retirement will come no sooner than April 16, 2027, so a February 2027 closing date falls inside that commitment. The freelancer should read April 16, 2027 as the earliest possible retirement date, not as a fixed shutdown day. If the museum extends the show past that date, Anthropic's model deprecations page lists the lifecycle status and retirement commitments for every Claude model.